**Which figure belongs in a cost forecast: $2 / $10 or $3 / $15?**

A forecast that assumed higher token prices from September 1, 2026, relied on a plan that was dropped. The $3 / $15 USD per million tokens (MTok) rate had been set to start on that date, but it was called off on August 10, 2026. The $2 / $10 USD per MTok rate, introductory until then, stayed in place as the standard price. The model concerned is Claude Sonnet 5.